An MCP server may end up running next to other MCP servers, so its tools should say which service they belong to. A Slack tool is therefore named `slack_send_message` rather than just `send_message`, and a GitHub tool `github_create_issue` rather than just `create_issue`. The general rule, given in the MCP server best practices reference of the mcp-builder skill in Anthropic's anthropics/skills repository, is snake_case in the form `{service}_{action}_{resource}`.